A logistics planner is sketching an automation on paper: a starting step, a few follow-up steps, and a fork for late shipments. He asks which named actions Claude has for assembling something like that in Softr, the AI app builder.

The Softr connector for Claude includes these workflow tools:

```
create_workflow
add_node
add_branch_node
create_branch
delete_node
```

A workflow in Softr is a multi-step automation with triggers, actions and branching logic. Going by the tool names, his sketch maps onto them directly: `create_workflow` for the automation itself, `add_node` for adding nodes, `add_branch_node` and `create_branch` for the late-shipment fork, and `delete_node` for removing a node he no longer wants.